**Q: A sample response I saw had `chat_cowork_unified_metrics`, but ours doesn't. What is that field, and why would it be missing?**

It is an optional field on rows from the Claude API's Get Connector Usage endpoint (`GET /v1/organizations/analytics/connectors`, Claude Enterprise plan, `read:analytics` scope). It reports connector use recorded while members had Chat and Cowork unified turned on, which means Cowork's features inside claude.ai chat. The figures are split into chat conversations, under `chat`, and Cowork sessions, under `sessions`.

The field is omitted from the response where Chat and Cowork unified is not available, so your parser should tolerate its absence. When it is present, a count inside it is null in date-range mode (requests with `starting_date`) where it cannot be computed.